Six Opus models (Claude Opus 4.6, 4.7, 4.8, 5, 5.5, 5.6), four Sonnet models (Claude Sonnet 4.6, 5, 5.5, 5.6), three each of Claude Fable and Claude Mythos (5, 5.1, 5.2) and Claude Haiku 5.5 form one list for automatic context summarization. Two platforms share that list for threshold compaction, in beta on the Messages API: Microsoft Foundry (hosted on Anthropic) and Claude Models on Google Cloud (Google managed).